# Forum thread: "Can I roll back after changing my tunnel's connect token Secret?"

**Question.** Our Claude Enterprise MCP tunnel runs on Helm. The connect token leaked, so I made a new Kubernetes Secret and changed our values to use it. Is the previous revision a safe fallback? And could I have just bumped `tunnel.tokenVersion`?

**Accepted answer.** The previous revision isn't a fallback. `tunnel.connectTokenSecret` names the Secret that holds the tunnel's connect token, and the old Secret still contains the leaked one. Don't set the old name again, and don't roll back to any revision that names it.

Wait until no old pod is left and each new pod is Ready, meaning connected to Anthropic. Then print the Secret that each pod reads (substitute your install name if it isn't `mcp-tunnel`):

```bash
kubectl -n mcp-tunnel get pods -l app.kubernetes.io/instance=mcp-tunnel,app.kubernetes.io/component=gateway \
  -o jsonpath='{..env[?(@.name=="TUNNEL_TOKEN")].valueFrom.secretKeyRef.name}'
```

Delete the old Secret only when the output contains the new name and nothing else. Any other name, or a missing new name, means you stop there.

The `tunnel.tokenVersion` route is for installs where a secrets tool writes the token. Those installs keep their existing Secret. The tool writes the new token into it, the engineer confirms that the Secret holds it, and then changing `tunnel.tokenVersion` to any new value and applying the change restarts the pods. The same wait applies: no old pods, and all new ones Ready. The matching warning there is that the leaked token must never be written back. Since you store the token yourself, switching to a new Secret was the right procedure.